The staff console at a planetarium needs two screens. One shows everything Claude can be equipped with for writing show scripts, and the other opens when someone clicks a single row. Agent Skills (folders of instructions, scripts and resources that extend Claude) have a Python SDK call on the Claude API for each screen.

`client.skills.list()` suits the overview, because it enumerates every Skill available to the workspace, Anthropic's pre-built ones and custom uploads alike. `client.skills.retrieve(skill_id=...)` suits the detail view. It needs an ID that is already known and returns that one Skill, with fields such as `display_name`, `latest_version_id` and `created_at`.

```python
client = anthropic.Anthropic()

# Overview screen
for skill in client.skills.list():
    print(skill.id, skill.display_name)

# Detail screen
skill = client.skills.retrieve(skill_id="skill_01AbCdEfGhIjKlMnOpQrStUv")
print(skill.display_name, skill.latest_version_id, skill.created_at)
```